**"Bash commands not executing": checks from plugin-dev**

The plugin-dev command-development testing guide (anthropics/claude-plugins-official) names three checks for a Claude Code slash command whose bash commands are not executing. Look at the `allowed-tools` field in the file's YAML frontmatter, verify with grep that each shell command uses the exclamation-mark-and-backtick syntax, and run the underlying command by hand. Its manual examples are `date` and `echo "test"`.

```bash
grep "allowed-tools" .claude/commands/my-command.md
grep '!\`' .claude/commands/my-command.md
date
echo "test"
```